**Q: My understanding is that Anthropic's EFS pairs zero data retention with misuse detection. Have I got that right, and what does EFS stand for?**

You have it right. EFS stands for Enterprise Frontier Safeguards. Anthropic says that it combines the privacy of zero data retention with safeguards for detecting misuse, and Anthropic calls those safeguards "state-of-the-art." The description comes from an Anthropic article dated September 1, 2026, titled "Developing Enterprise Frontier Safeguards with our customers," in which Anthropic described developing Enterprise Frontier Safeguards together with its customers.